`"summarized"` is a value of `thinking.display`, the Claude Messages API field that sets which text thinking blocks hold. With it, reasoning blocks hold summary text and progress update blocks hold summary text as well. Nothing tells a progress update from reasoning. The value needs no beta header.

```json
{"thinking": {"type": "adaptive", "display": "summarized"}}
```